Bedrock global endpoints use dynamic routing for maximum availability, while Bedrock regional endpoints guarantee data routing through specific geographic regions. Amazon Bedrock offers this pair starting with Claude Sonnet 4.5, Claude Haiku 4.5, and Claude Opus 4.5. The regional type carries a 10 percent premium over the global type. Implementation details for either one depend on whether your code calls `bedrock-mantle` or `bedrock-runtime`.